**Why plugins' local servers and user-configured servers stop in Claude Desktop on 3P**

In a third-party (3P) Claude Desktop deployment, a plugin's local MCP server (the `stdio` kind) may be disallowed, and Claude Code may refuse to connect servers that users or projects configured. An action that a hook would have checked through one of them then proceeds by default. One cause of this behavior is a set `allowedPluginMcpServers` key, the URL-pattern list of remote plugin servers introduced in version 2.2553.0, whose entries cannot permit local servers. Where `parentSettingsBehavior: merge` is absent, Claude Code managed settings usually override the key.